**With `write:claude_tag` I can remove anything in a Bundle, correct?**

Not quite. The Claude Tag API (beta, Claude Enterprise organizations only) can't delete a read-only credential, whatever scope your Enterprise Admin API key has. Read-only credentials include ones of a type that the API can't add, and you can spot them because their `read_only` field is `true` when you list or retrieve them. Those have to be deleted in claude.ai.

For a credential that isn't read-only, you delete it through the API by sending its ID. Either way, deletion is permanent, Claude's access through the credential ends within about a minute, and the secret keeps working at the outside service until you revoke it there.